**"Text-to-SQL with Claude"**

"Text-to-SQL with Claude" is the Claude Cookbooks guide to generating complex SQL queries from natural language. It uses prompting techniques, self-improvement, and retrieval-augmented generation (RAG) to do so. The guide also explores how to evaluate and improve the accuracy of the generated queries, with evaluations (evals) that test for syntax, data correctness, row count, and more.